**Quick one: can the file entry in `resources` be just `type` and `file_id`?**

Yes. When you mount a file into a Claude Managed Agents session (beta), `mount_path` can be left off. The sandbox then names the file after its ID, at `/mnt/session/uploads/<file_id>`. A minimal version in the Python SDK:

```python
session = client.beta.sessions.create(
    agent=agent.id,
    environment_id=environment.id,
    resources=[{"type": "file", "file_id": file.id}],
)
```

Give the upload a descriptive name so the agent can tell what it is looking at. If you would prefer a readable location that you can predict, supply the field: `"mount_path": "/data.csv"` puts the file at `/mnt/session/uploads/data.csv`.